**I'm a bit nervous about this: could Claude Tag send a request from a Slack channel task to some random server that nobody approved?**

In an Anthropic-hosted environment, Agent Proxy stops that. Agent Proxy is the network layer between the session's sandbox and any external host, and it blocks an outbound request unless at least one of three things allows it: a credential's allowed websites, an allowed domain, or the network access level of the environment the session runs on. If none of the three covers the host, the request is blocked. One category of traffic isn't checked there: GitHub API requests and git operations go through the separate GitHub proxy instead of Agent Proxy.